**Wait answer `content` after a user interruption**

The wait answer is the ordinary `tool_result` that your application returns for Claude's `wait` call when it uses async tools on the Claude Messages API. It gains a recommended ending in one case: the user wrote while you were holding the call unanswered, and some tool call remains running. Anthropic recommends appending a space and the reply instruction, as in this answer for a wait held 45 seconds. The API doesn't check the wording.

```json
{
  "type": "tool_result",
  "tool_use_id": "toolu_02",
  "content": "No news. The wait ended after 45 seconds. If a message from the user follows that you have not answered and it needs a tool call, make that call now. Otherwise write your reply in a response with no call, even if you can only say that the work is still running. Do not call wait in that response."
}
```